The earnings-analysis skill's workflow in anthropics/financial-services names red flags, and any one of them means the wrong quarter was obtained. They include a release date more than 90 days old, relying on expectations rather than on what a search found, not having seen a press release or filing confirming the quarter exists, using data from training without searching, and being unable to state the exact release date. If any is present, Claude is told to stop and search again.